**We run on both Google Cloud and Microsoft Foundry (the Anthropic-hosted kind). Do I need separate model allowlists for compaction that keeps recent turns?**

One list covers both. Claude Models on Google Cloud (Google managed) and Microsoft Foundry (hosted on Anthropic) support the same models for keep-tail compaction, the Messages API beta (`compact-2026-09-04`) that summarizes older turns and preserves recent ones verbatim:

- Claude Fable 5.2, 5.1 and 5
- Claude Mythos 5.2, 5.1 and 5
- Claude Opus 5.6, 5.5, 5, 4.8, 4.7 and 4.6
- Claude Sonnet 5.6, 5.5, 5 and 4.6
- Claude Haiku 5.5

Don't reuse that allowlist for Microsoft Foundry (hosted on Azure), which supports fewer models.